**A modest speedup on hard physics, paid for in score**

Small gains in speed and cost, at a measurable loss of quality, were the outcome when a lone Claude Opus 5.5 agent was told to hurry on research-level physics. The median problem finished 7% sooner and 4% cheaper, but the grade fell 3.0 points, with a 95% interval of 0.4 to 5.6. A multi-agent team's typical time shifted 3% at most, and its score showed no clear movement. The nudge was Anthropic's "time matters" sentence plus an elapsed-time clock, tested September 24, 2026, on 70 internal problems adapted from CritPt, whose scores can't be compared with published results.